Over 20 annotations for documentation are supported when Claude Code works on Lua through the Lua Language Server, together with finding references, renaming symbols, formatting code and validating syntax. The Claude marketplace listing describes these as part of the full language server capabilities that let Claude understand a Lua codebase, and the plugin that provides them is Lua LSP.